Every few months, someone on a travel-planning team reopens the same ticket: their Claude API agent on Claude Fable 5.1 loses reasoning whenever history is summarized in the background, and nobody has found a rewrite that avoids it. They cannot use the `compact-2026-09-04` beta.

Preserved thinking ties each `thinking` block to the conversation that preceded it, so edits to earlier content invalidate the block. When an edit has no append-only form, the fix is a decision rather than a code change. The team measures what the edit costs and then picks a production value for `prefix_mismatch_behavior`: `"error"` to fail loudly or `"drop_block"` to degrade and keep serving. They set the value explicitly and log the results. Finally, they record the cause as measured and decided, with the setting and its cost, so the next engineer does not argue it again.